**`BetaConnectorToolPolicy`**

`BetaConnectorToolPolicy` is an object in the beta Connectors API, which is part of the Organization API on the Claude Platform. It represents the most that members may allow for one tool, and an owner is the one who sets it. There is also a special entry written as `*`. That entry applies to tools that do not have an entry of their own.